A wedding-planning service has a main agent that passes tasks to a venue helper, which in turn calls a catering helper. The developer gives the catering helper an extra site that the main agent is not permitted to use, expecting the helper to reach it. It cannot.

In a multiagent Claude Managed Agents session, the main agent is the coordinator and the helpers are roster agents. Every `web_search` or `web_fetch` domain list on the path to a thread applies together. The catering agent is bound by its own lists, by the lists of every agent that called it, and by the coordinator's current lists.

The `allowed_domains` lists intersect, so a host must pass all of them. The `blocked_domains` lists union, so a block anywhere on the path holds. A roster agent can narrow access but never widen it, so the extra site must also be allowed by the venue agent and the coordinator.